After each outage, a site reliability engineer named Wen copies chat messages into one document and alert times into another, then lines them up by hand. Messages get missed, and he is never sure exactly when the page was acknowledged.

Connectors in Claude Cowork replace the copying. A connector lets Claude work directly with a system, and Wen adds one for each tool he wants Claude to use, with permissions and access staying under his control. Two matter most for an incident postmortem. The Slack connector reads the incident channel end to end and pulls every timestamp, decision, and status update. The PagerDuty connector pulls the alert timeline, who was paged, and when the incident was acknowledged and resolved. With both connected, he names the incident channel in his prompt and asks Claude to reconstruct the sequence of events.